"No audio in Docker" is a common issue listed in the PulseAudio guide of the Zoom plugin's video-sdk skill, in the anthropics/knowledge-work-plugins GitHub repository. It concerns applications built on the Zoom Video SDK for Linux. The guide's solution is to use virtual audio devices in the SDK instead of system audio.